Using 24 percent fewer input tokens did not cost quality in Anthropic's agentic search measurements; performance went up by 11 percent on average. The comparison started from basic search tools and was run on benchmarks including DeepSearchQA and BrowseComp, which exercise complex information retrieval and multistep web research. The addition responsible for both numbers was programmatic tool calling, the Claude API feature where Claude invokes tools from a code execution container and can filter data before it reaches the context window.